**Does Claude Code's auto mode just guess which of my data is sensitive, or can I point it to the right places?**

You can point it there with the Sensitive data locations & audiences entry of `autoMode.environment`. The entry has two parts. First, list the buckets, databases, or paths holding personal data, confidential business data, credentials, regulated data, or similarly sensitive material. Second, say which audiences the data in each location may be shared with. Given that information, the classifier that reviews tool calls in auto mode protects those specific locations and doesn't have to guess from content. Write the entry in plain prose, and keep `"$defaults"` in the array so the built-in entries stay.